**Foundry + Claude + C#. On Bedrock I used `AnthropicBedrockCredentialsHelper.FromEnv()`. Equivalent?**

The Foundry counterpart is `DefaultAnthropicFoundryCredentials.FromEnv()`. You use it with `AnthropicFoundryClient`, the Anthropic C# SDK's client for calling Claude through Microsoft Foundry. That client comes in its own NuGet package, `Anthropic.Foundry`, separate from the `Anthropic.Bedrock` package that you used before.

Explicit credentials work too, so `AnthropicFoundryClient` gives you the same two choices that you had on Bedrock: the `FromEnv()` call or credentials that you provide directly. The naming pattern differs between the two platforms, though. The Foundry type starts with `Default` and ends in `Credentials`, with no `Helper` suffix.